**Controlling input cost in the Claude API TypeScript SDK**

Two techniques help a TypeScript application keep its Claude API spending under control, and they act at different moments. Prompt caching lowers what is paid for context that repeats from one request to the next. Token counting happens before a request is sent and tells the developer roughly what its input will cost.

Prompt caching fits workloads in which a large, unchanging body of text accompanies many calls. A typical case is a document of around 50KB placed in the `system` prompt while users ask a series of different questions about it. The simplest way to enable caching is the automatic form: add `cache_control: { type: "ephemeral" }` as a top-level parameter of `client.messages.create`, and the API caches the last cacheable block.

The saving is not immediate. The first request is billed at full cost. Later requests are cheaper, and the reduction covers only the portion of the prompt that was cached.

Token counting uses a separate SDK method, `client.messages.countTokens(...)`. It reports how many input tokens a request contains without waiting for the request itself to go out, so the number can be turned into a cost estimate in advance.

The two techniques answer different questions. Caching answers how to pay less for text that is sent again and again, while counting answers how large a particular request's input is before the application commits to it.